Claude Motion, Claude's tool for animating charts, text, shapes, and images, has a default activation date on Enterprise plans. According to the Claude changelog, it turns on by default on January 6. The default carries two conditions: the organization must be eligible, and it must not have chosen a setting. The changelog states this date for Enterprise plans, while general availability covers both Team and Enterprise.